At month's end, a landscaping firm's estimate generator shows fewer finished agent sessions in its own database than actually ran. The database is filled only by pushed notifications, and no error ever pointed to a gap.

Claude Managed Agents webhooks, in beta on the Claude API and Claude Platform on AWS, aren't a durable log. An event can fail to arrive in three ways:

1. No endpoint was subscribed to its type when it was emitted. Subscribing later doesn't backfill it.
2. The last of up to three delivery attempts failed. The event is dropped, not queued, and nothing signals the loss.
3. The endpoint was disabled at the time. Re-enabling it doesn't replay the event.

An application that must observe every transition has to reconcile by listing or fetching the resource through the API. The firm can keep webhooks for prompt updates and add that comparison.